**The time limit on the sync wait**

The time limit on a wait for `session.files_synced`, such as 5 minutes, stops the client from polling, but the server's work may continue. This preview event is sent by a self-hosted Claude Managed Agents server when it finishes copying a turn's outputs. If the limit is reached, the server might still be copying. Confirm that you have every file before you delete the session, because deleting it deletes its outputs.